**Damaged-file messages in the Claude Desktop offline package on Linux**

"Failed to start Claude's workspace", followed by a message that begins "Claude couldn't install a file from its own package", tells you that a file in the VM workspace bundle is damaged. A message that begins "Claude Code's files are missing or damaged" points to the Claude CLI binary instead. Both components are built into the offline `.deb` of Claude Desktop on third-party (3P), which supports Ubuntu 22.04 or later. The app shows these two messages when the `disableAutoUpdates` setting is `true`.